# The orchestration mode as a state machine

An orchestration mode is a session-level switch that tells Claude to fan substantive work out to parallel subagents by default. It is not a Claude API parameter. Anthropic's Python example implements it in a class, `ModeAgent`, and announces it with mid-conversation system messages (`{"role": "system", ...}` entries inside `messages`), which require a model and platform that support them.

## State

| Field | Initial value | Meaning |
|---|---|---|
| `mode_on` | `True` by default | The setting the application wants |
| `_mode_announced` | `False` | Whether the model has been told the mode is on |
| `_exit_pending` | `False` | Whether an exit notice is owed |
| `_turns_since_reminder` | `0` | User turns since the last entry text or refresher |

A single `self.messages` list holds the conversation, reminders included, and survives from one `turn()` call to the next.

## Transitions

`set_mode()` sends nothing to the API. It edits the fields, and the effect appears with the next user turn. Disabling a mode that was never announced leaves `_exit_pending` false. Disabling an announced mode sets it, and re-enabling before the next turn clears it again, so the model never learns of the gap.

## Outputs

At the start of each turn, `_due_system_messages()` converts state into notices:

1. If an exit is pending, it emits `MODE_EXIT`.
2. If the mode is on and unannounced, it emits `MODE_ENTER`, the full mode text.
3. If the mode is on, already announced, and `_turns_since_reminder >= TURNS_BETWEEN_REFRESHERS`, it emits `MODE_REFRESH`, a one-line reminder.
4. Otherwise the list is empty.

The counter returns to 0 on `MODE_ENTER` and `MODE_REFRESH` and rises by one per `turn()` call. Tool round trips within a turn do not move it.